A privacy lead is tired of reformatting risk write-ups so that they look like the ones her review committee is used to reading.

The privacy-legal plugin in Anthropic's claude-for-legal GitHub repository addresses this with the "PIA house style" section of its practice profile. A PIA is a privacy impact assessment. During setup, the cold-start-interview skill asks for one representative PIA that she is happy with, called the seed PIA, and extracts its structure. The section then records:

- **Trigger:** what requires a PIA, such as new data collection or a new vendor
- **Format:** the structure extracted from the seed PIA
- **Depth:** typical length and level of detail
- **Sign-off:** who approves
- **Template structure:** the seed PIA's section headings and the rough content of each

The `/pia-generation` skill uses the trigger, format, depth and sign-off as the default template for every PIA that it drafts.